Noor is adding sign-in to a remote Model Context Protocol (MCP) server and wants to propose a change to how clients register and which permissions they request. Because the topic feels like security, she plans to take it to the MCP Security Interest Group.

Her proposal has a different owner. Authorization protocol mechanics, meaning OAuth flows, scopes, client registration and token handling, are out of scope for the Security Interest Group and belong to the Authorization IG (Interest Group) and its spawned Working Groups. Noor should take the registration and scope ideas there. Some topics sit at the boundary between the two groups: token confusion, audience mismatch and SSRF (server-side request forgery) in metadata discovery. If her testing turns up one of those, it concerns both the Security Interest Group and the Authorization IG.